Within a single week, a plant's estimator might open a phone photo of a marked-up print, a forwarded email thread with the requirement buried several messages deep, and a customer portal export whose fields come in an unfamiliar order. The same week could also bring a spreadsheet of line items without drawings and a PDF drawing package sent with a "can you do this?" email. These are the five arrival formats for requests for quotation listed by customer-inquiry-intake, a skill in the Claude for Manufacturing plugin.